A support lead at a bicycle retailer mentions the team's Slack bot and gets a warning in the thread where she expected an answer. She wants to know what decides which one appears. The bot is the Slack × Claude Managed Agents bridge from Anthropic's claude-quickstarts repository, and it reads `stop_reason`, the field on the session's idle event that says why the agent stopped.

Only `end_turn` causes the agent's reply to be posted. With `requires_action`, which happens when an `always_ask` tool is called, the bridge posts a warning that the agent is waiting on an approval nobody can give, and it holds back the half-finished preamble. Three other values also produce a warning: `budget_reached`, `refusal` and `retries_exhausted`. The warning in her thread means the session went idle for one of those four reasons.